**Add-AppxPackage and Add-AppxProvisionedPackage for the Claude Desktop MSIX**

`Add-AppxPackage` and `Add-AppxProvisionedPackage` are the two PowerShell commands for installing the MSIX package of Claude Desktop for Windows, which is packaged as a per-user application. The first registers Claude for the current user only:

```powershell
Add-AppxPackage -Path "Claude.msix"
```

The second stages it machine-wide, so every user on the device gets it, including standard users without admin rights:

```powershell
Add-AppxProvisionedPackage -Online -PackagePath "Claude.msix" -SkipLicense -Regions "all"
```